Before asking for a document review in Slack, it helps to know whether Claude can reach your team's document tool from that particular channel. You can find out by asking Claude Tag itself: post `@Claude what can you access from this channel?` in the channel you plan to use. If the answer shows a gap, for example no link to the tool holding your checklist, take it to an admin, who is able to add a connection that the channel is missing.